33% is the progress a Canopy epic should show when 1 of its 3 child issues is Done. Children join an epic, the parent issue that groups them, through their Epic field, and the epic's detail panel lists them along with that progress figure. On the Roadmap view the epic is drawn as a timeline bar, and setting a due date should be reflected in the bar. Canopy's `BUILD_PLAN.md`, in the archived repository anthropics/riv2025-long-horizon-coding-agent-demo, requires all of this in its epic test scenario, number 4.